`POST /v1/sessions/{session_id}/resources` is AddResource in Claude Managed Agents (beta). It attaches a resource of type `file` or `github_repository` to the session named in the path. Neither type works when the session's environment is self-hosted: such environments reject both and accept only `memory_store`, which attaches at session creation and not through this endpoint.

```
POST /v1/sessions/{session_id}/resources
x-api-key: <key>
anthropic-version: 2026-10-21
anthropic-beta: managed-agents-2026-04-01
```